Uploading the unfilled template by mistake is the probable explanation when every Contact Name in a TRES Finance contacts file is blank, and the user is told about the blank names. The user is also informed when the file holds a header row and no data rows beneath it. That explanation and both notices come from the `tres-import-contacts` skill in the TRES Finance plugin for Claude Code.